When Claude spend needs explaining, a developer may want it per workspace, API key, model or service tier, or per user or service account behind each request. Other needs are a list of top consumers by cost, requests or tokens, and a view over time in per-minute, hourly or daily buckets. The beta Usage and Cost Analytics API fits all of these. In a Claude Console organization it returns data similar to the Console's Usage and Cost pages.